The Claude Academy tutorial "What does AI know about me?" opens from an everyday observation: people sometimes bring an AI questions they wouldn't broadcast. It names three examples, which are medical questions, money worries, and emails a person is nervous to send. These cases set up its central question of what an AI actually knows after receiving such details.